**We wrap each user message in our own instructions before sending it to Claude. Hidden from the customer?** I believed only the text that the end user typed would be visible. The customer holds their Enterprise Frontier Safeguards bucket.

Your wrapper is visible to them. Enterprise Frontier Safeguards (EFS) Transcripts, the readable copies of prompts and responses, show user messages including text that you add to them. They also show Claude's responses and tool calls with their results. If you prepend formatting rules or retrieved context to a user message, a customer who holds the bucket can read it in the Transcript. The bucket receives Transcripts only for requests that lead to a Safety Case, but a customer who sends requests might infer your added text even without one.